Turning on `inference.gateway.streaming` makes a self-hosted Claude Managed Agents server compute its streaming address from `inference.gateway.url`, the URL of your model gateway. The change depends on the request format:

| `inference.gateway.format` | Streamed call goes to |
| --- | --- |
| `bedrock-invoke` | The same URL with `-with-response-stream` appended |
| `vertex-raw-predict` | The same URL with `:streamRawPredict` replacing `:rawPredict` |

The configured URL keeps `:rawPredict` even while streaming is on, so do not write `:streamRawPredict` there.